A camping-gear rental site rolls out a change to the Kubernetes deployment that connects Claude to its inventory server. The new pod won't start, and the developer can't find an explanation in the logs she usually reads.

The deployment is the stack for an MCP tunnel in Claude Enterprise, which includes a tunnel client and a proxy. Proxy errors are written to the proxy's log. Startup is the exception to remember on Helm: a new pod logs its startup errors in its `check` container, so that is where to look when a fresh pod fails early.

Once the message reveals the faulty setting, editing it is only part of the repair. After you edit a setting, apply the change. On Helm, the commands use `values.yaml` and the name `mcp-tunnel`, unless the install was given another name, which then replaces `mcp-tunnel` in each command.